Deepgram's SDKs (software development kits) appear among the getting-started resources in the Deepgram README of the Claude Cookbooks (anthropics/claude-cookbooks). Four are listed: the Python SDK at deepgram-python-sdk, the Node SDK at deepgram-node-sdk, the .NET SDK at deepgram-dotnet-sdk and the Go SDK at deepgram-go-sdk. Each of these repositories belongs to the deepgram organization on GitHub.